**I assumed only admins could change a channel's Claude Tag instructions. Is that the default, and where's the toggle?**

The default is more open than that. Anyone in a Slack channel who is also a member of your Claude organization can edit that channel's instructions from the **Configure** link in the footer of Claude's replies. The setting that controls this is **Channel member edits**. In the Claude Tag admin settings, it's under **Channels** on the **Advanced** tab, and it appears on the **Slack** page as well as on each workspace's page and each channel's page. Its options are **Inherit**, **Allow** and **Block**, and **Block** is the one that stops members from changing channel instructions.